Signing in to sites with logins saved in 1Password is an ability that Anthropic announced as "coming soon" for its proactive agent app. It carries a condition, which is that the user gives permission. The announcement appeared in Anthropic's introduction of Claude Duet, the app that will be able to use a person's saved 1Password logins in this way.